Two administrators at a university research lab are tidying up the team roster on the same afternoon. One of them submits a change and gets HTTP status 409 back, although her request looks correct.

The Claude API's Organization error for this case is `concurrent_membership_change`. It means another change to the organization's members is in progress. The remedy is about timing: retry the request once the other change completes. In the lab's case, she waits for her colleague's update to finish and then sends her request again.

A script can recognize the situation by the error code, which also appears in the `details` object of type `ConcurrentMembershipChangeErrorDetails` as `error_code: "concurrent_membership_change"`.